**Q: Civic IQ only shows solicitations that are still open, right?**

No, it covers past ones as well. Civic IQ, the Claude marketplace listing for companies that sell to US state and local government, searches both open and past solicitations. A solicitation here means an RFP (request for proposals), an RFQ or a bid. Five filters are available to narrow the results: keyword, agency, state, agency type and status. You could, for example, ask Claude in plain language for solicitations in one state that match a keyword. RFP search is included in Civic IQ's free plan, which needs a Civic IQ account but no credit card.